Which IAM names go into a policy that denies long-term Amazon Bedrock bearer tokens, the API keys that can call Claude without request signing? The answer depends on the endpoint, and the prefix is the detail to get right. The endpoint that serves the Messages API, `bedrock-mantle`, uses its own name as the prefix: action `bedrock-mantle:CallWithBearerToken`, condition key `bedrock-mantle:bearerTokenType`. The endpoint for `InvokeModel` and `Converse`, `bedrock-runtime`, uses the shorter `bedrock` prefix: action `bedrock:CallWithBearerToken`, condition key `bedrock:bearerTokenType`. Write a Deny statement for each one.